A complete tool definition in the `tools` array is what a `tool_reference` resolves to in the Claude API. A `tool_reference` is the pointer that tool search returns for a discovered tool. If it names a tool that the array lacks, the request fails with a 400 error. Every discoverable tool therefore needs a full entry, even when it is deferred:

```json
{
  "name": "my_tool",
  "description": "Full description here",
  "input_schema": {
    "type": "object"
  },
  "defer_loading": true
}
```